`morning-plant-pulse`, in Anthropic's Claude for Manufacturing plugin, publishes a site's Operations Command Center dashboard using the `Artifact` and `ArtifactData` tools. If either tool is unavailable, including on an unattended run, the skill tells Claude to give the page in the conversation, along with its placement line ("save it over yesterday's") and the words "the dashboard was not updated." The day record, the skill's per-day production record, still appears in the structured output, marked not stored. In this case the skill forbids the words "updated," "scheduled" and "shared."